**API controls and the OAuth client for in-app Google sign-in**

**Security > Access and data control > API controls** in the Google Admin console is where a Google administrator allows the OAuth client used by Claude Desktop's in-app Google sign-in (19.28495.1 or later) to Claude Models on Google Cloud (Anthropic managed). The step applies if the organization restricts which apps can access Google data. The administrator chooses **Specific Google data** with the scopes that Claude Desktop requests by default:

- `openid`
- `email`
- `profile`
- `https://www.googleapis.com/auth/claude.api`